Betty Woods, Scaled Success Lead for Global Programs at Miro, said she uses Claude Cowork as a thought partner about 80% of the time. Her typical input is a brain dump: "Here's the problem I'm trying to solve, and here's what I'm thinking. What do you recommend?" The Cowork project she set up holds her team's strategy, how the work connects to specific OKRs and her communication styles for Slack, email and LinkedIn. Woods told Anthropic that what comes back is usable right away, and that she mainly refines it only when crafting specific messages.